Checking the latest delivery results of an OpenTelemetry destination, along with its configuration and state, is done in the Claude API with Retrieve a Telemetry Destination. Altering its settings, state or workspace coverage is the job of Update a Telemetry Destination. Removing it, which also removes its workspace list, is Delete a Telemetry Destination. These three beta Organization endpoints use `GET`, `POST` and `DELETE` respectively on `/v1/organizations/telemetry_destinations/{destination_id}`.